What fallback credit does not do is as specific as what it does. This Claude Platform beta reprices cached tokens on the retry of a refused request, but it is not a refund: the refusal is not paid back, and neither are server tools that ran before it. It is not retroactive either, so a retry that was served at the normal price never receives a credit afterward. A retry that the API rejects is a different case, since it isn't billed.